**Q: Suppose Claude Code runs `git clone` mid-session under the sandbox runtime. Is the new repo's `.git/hooks` protected like the one at my project root?**

That depends on the operating system. On macOS, yes: the sandbox runtime (`@anthropic-ai/sandbox-runtime`, a beta research preview) evaluates its built-in denies, such as `.git/hooks` and `.mcp.json`, at the moment of each write, so nested files and repositories created during the session are covered. On Linux and WSL2, no. The deny list is assembled once at launch. It reliably covers the project root and does a best-effort shallow scan for nested copies present then, but whatever `git init`, `git clone`, or scaffolding creates later falls outside it. The package README explains the scan under `mandatoryDenySearchDepth`.